**When the credential isn't the problem**

Tomás maintains an internal automation tool that launches Claude Code with several environment variables set. After a colleague edits the launch configuration, runs begin to fail. Tomás spends an hour checking his key and token before reading the message closely:

```text
Invalid request header from the environment · Fix the environment variable
```

This wording points away from the token variables. Claude Code copies values from some other environment variables into request headers, and `CLAUDE_AGENT_SDK_CLIENT_APP` is one example. One such value contains a character that an HTTP header can't carry: a line break, a NUL byte, or a character above `U+00FF`. Claude Code stopped the request before anything was sent.

The description that follows in the message names the variable to fix. Tomás re-sets that variable, retyping the characters near the reported position rather than pasting the same text again.